**Three chunks of output piled up for one async call. Three `tool_result` blocks or one?**

One. With async tools on the Claude Messages API, each message carries a single result per call. Join the pending late outputs (output sent after the call's first `status: "running"` result) into one `tool_result` block, and use the `status` of the newest output. For text, separate the outputs with a line break:

```json
{
  "type": "tool_result",
  "tool_use_id": "toolu_01",
  "content": "Job 12: FAILED test_login\nStill running: 120 of 228 tests done so far.",
  "status": "running"
}
```

Here the newest output says that work continues, so the block is `running`. Joining applies only among late outputs. Never merge a late output into the call's first running result.